# Worked Example: Recalling a Pricing Decision with Wispr Flow

The Claude marketplace listing for Wispr Flow, an integration that brings recorded meetings, notes and tasks into Claude, illustrates meeting recall with one sample question.

**The request.** A user whose Wispr Flow account is connected to Claude types: "What did we decide about pricing last week?" The request is in plain language, which matches the listing's statement that Claude can query a connected account in natural language to surface the right meeting, transcript or note.

**The sequence.** The listing describes three actions in response:

1. Claude finds the meeting.
2. Claude reads the transcript.
3. Claude answers the question.

**A follow-up.** Suppose the pricing discussion ran across several meetings. The user could next ask for the action items, decisions and open questions from all of them. Wispr Flow's listing covers this case under summarizing and extracting, which it says applies to any recording or series of meetings.

**The meeting tools.** Six of the integration's tools, the named operations it exposes to Claude, deal with meetings:

- `search_meetings`
- `get_meeting`
- `get_meeting_by_calendar_id`
- `list_meeting_series`
- `list_upcoming_meetings`
- `get_upcoming_meeting`

**When access happens.** Both requests in this example begin with the user. By the listing's account, Wispr Flow content is accessed only when the user asks, and everything remains tied to that user's account.